**A colleague told me about the Candid plugin for Claude, and I got the impression it's just a directory lookup for charities. Am I right, or does it do more than find organizations?**

It is described as doing more than that. According to its listing in the Claude marketplace, the Candid plugin brings Candid's "comprehensive nonprofit and funder data directly into Claude." Searching organizations is one use, and the listing puts the scale at millions of organizations. It also says that users can discover funding opportunities and access expert knowledge and social sector news. All of this, the listing states, happens "through natural conversation," so a user asks Claude in ordinary language. These descriptions, including the word "comprehensive," are the listing's own claims.